**Is there an official way MCP SDKs get ranked by quality?**

Yes. SEP-1730, titled "SDKs Tiering System", is a Standards Track proposal for the Model Context Protocol (MCP). Inna Harper and Felix Weinberger wrote it, and it was created on 2025-10-29. It sorts MCP SDKs into three tiers of support, using objective and measurable criteria that cover feature support, maintenance commitments and quality standards.

The proposal has reached Final status, which means its text is kept as a historical record of the design as it was accepted. Anything that changed in the protocol after finalization does not appear in it, so rely on the current MCP specification and its changelog for authoritative requirements.